**Creating a server with `FastMCP` (MCP Python SDK version 1)**

`FastMCP` is the class that creates a Model Context Protocol (MCP) server in version 1 of the MCP Python SDK. After the import, one line initializes the server:

```python
from mcp.server.fastmcp import FastMCP

mcp = FastMCP("DocumentMCP", log_level="ERROR")
```

The resulting `mcp` object is a fully functional MCP server that can handle tool definitions, client connections and message routing. Version 2 of the SDK renamed the class to `MCPServer`, so this import fails there.